Before any checklist work, the launch-review skill from the product-legal plugin in Anthropic's claude-for-legal repository has Claude answer four questions in plain English. What does the thing do? Who uses it: existing users, new users or a new segment? What is new, and what extends something that was already reviewed? Are there any new data, new vendors, new claims or new jurisdictions? This is Step 2 of its workflow, titled "Understand what's launching."